# Questions and Answers: Pre-Launch Testing With the Zoom Plugin's Guide

These answers draw on the testing guide in the Zoom plugin, a partner-built Claude plugin in Anthropic's knowledge-work-plugins GitHub repository.

**How long is the "Before Going Live" checklist?**
It has eight items. Three concern access: running the OAuth flow end-to-end, verifying webhook signature validation, and verifying recording download permissions. Two concern coverage: multiple user types and the SDK on all target platforms. The other three concern strain and failure: graceful handling of rate limiting, error scenarios, and a load test at the expected user volume. These groupings are only a memory aid, since the guide presents a single list.

**Which roles and failures does it name?**
Host, participant and admin are the user types. Invalid tokens and network failures are the error scenarios.

**How can I see whether an API call passed?**
Wrap it in the guide's helper, which takes a label and a function:

```javascript
async function testAPICall(name, fn) {
  console.log(`Testing: ${name}`);
  try {
    const result = await fn();
    console.log(`Pass: ${name}`);
    return result;
  } catch (error) {
    console.error(`Fail: ${name}:`, error.message);
    throw error;
  }
}
```

It announces the test and awaits `fn`. Success logs "Pass" and returns the result, while failure logs "Fail" with `error.message` and rethrows.

**How can I rerun a webhook event that I saved to a file?**
Use the guide's replay function, which parses the stored JSON payload and awaits your handler, called `processWebhook` in the example:

```javascript
async function replayWebhook(filename) {
  const payload = JSON.parse(fs.readFileSync(filename));
  await processWebhook(payload);
}
```